An error page greets a developer of a dog-agility scoring app where the session viewer should be. He ran `ant beta:sessions connect` with `--web` (`ant` CLI 1.32.0 or later) to watch his Claude Managed Agents session in a browser.

The recovery has three steps, taken in order on the machine that runs the CLI:

1. Paste the URL from the terminal into a browser's address bar within 2 minutes of its being printed.
2. If the viewer still won't open, or the 2 minutes are over, press Ctrl+C, rerun with `--no-browser`, and paste the new URL.
3. If that URL also fails, press Ctrl+C, rerun without `--web`, and use the terminal view.

```bash
ant beta:sessions connect sesn_011CZkZAtmR3yMPDzynEDxu7 --web --no-browser
```

A machine without a browser skips directly to step 3, because the local server accepts no connections from other machines.